Several scripts for a coding-bootcamp homework reviewer refer to a saved Claude login called `grading`. The new cohort gets its own Claude Platform workspace, and the instructor who maintains the scripts would rather repoint `grading` than rename it everywhere.

Anthropic's `ant` CLI calls that saved login a profile, and repointing it takes an edit followed by a fresh sign-in:

```sh
ant profile set workspace_id wrkspc_01... --profile grading
ant auth login --profile grading
```

The first line changes only the profile's config. It does not rebind credentials that were issued earlier, so stopping there leaves the old token in place, still tied to the previous cohort's workspace and showing only its resources. The second line mints a token for the new target. Afterwards, `ant auth status` shows the active workspace, and the scripts keep using the same name.